**Q: I run marketing for a small brand and I'm new to these tools. If I use Runway Agent, do I need to come up with the creative concept myself first?**

Not according to Runway's listing on the Claude Marketplace. Under the heading "Create from a brief," the listing says the user describes the product and the audience, and Runway Agent, the Claude-powered agent in the Runway Creative platform, finds the angle. From there it builds ads, product videos and social posts, which the listing describes as "sized for every placement." Your input is the description of what you sell and whom you want to reach. The angle and the resulting ads, videos and posts are what the listing says Runway Agent supplies.